**Code review: is `errors="replace"` hiding bugs?**

*A colleague's Python handler for Claude's `str_replace_based_edit_tool` passes `errors="replace"` when saving. I've always been told to fail loudly on encoding problems. Should I ask them to drop it?*

Keep it. In a Python implementation of the Claude API text editor tool's `str_replace` command, an error during the write would leave the file empty. With `errors="replace"`, invalid Unicode is written as `?` and the write completes. The save step should look like this, where `new_content` is the file text after the replacement:

```python
# Write ? for invalid Unicode, since an error here would leave the file empty
with open(file_path, "w", encoding="utf-8", errors="replace") as f:
    f.write(new_content)
```

The cost is a `?` wherever invalid Unicode appeared. Creating a backup before edits to important files remains recommended as well.